By default, a TypeScript Agent SDK application picks up user settings (`~/.claude/settings.json`), project settings (`.claude/settings.json`) and local settings (`.claude/settings.local.json`), matching what the Claude Code CLI loads from the filesystem. You get this behavior from `query()` whenever the `settingSources` option is left out or set to `undefined`. Certain other inputs fall outside that option's control and are read whatever it says.

```typescript
import { query } from "@anthropic-ai/claude-agent-sdk";

const result = query({
  prompt: "Run CI checks",
  options: { settingSources: undefined } // same as omitting it
});
```